Removing the transcript of an agent's work in Claude Managed Agents takes an action by the developer: deletion. Until that happens the transcript stays, because Managed Agents sessions are stateful resources. This persistence is stated alongside the beta product's zero data retention (ZDR) status, which is not eligible apart from self-hosted Managed Agents under Legacy ZDR. The sessions endpoint, `/v1/sessions`, is one of the endpoints that this data handling status covers.